A chess-coaching app sells game reviews at a flat price, and one long endgame analysis can wipe out the margin on that sale. The developer added "keep your reasoning brief" to the prompt, but needs a limit that cannot be exceeded.

On the Claude API, the hard ceiling on thinking cost is `max_tokens`. It caps the total output of one request, and that total counts Claude's thinking together with the response text the player reads. Because both draw from the same allowance, the value has to be large enough for the reasoning and for the finished review.

When output reaches the cap, the response stops and reports:

```text
stop_reason: "max_tokens"
```

The app should check for that value before showing a review as complete. The `effort` parameter also influences thinking depth, but it guarantees no token count, so it cannot serve as the ceiling.